The team behind a hotel's voice concierge wrapped its refusal retry in an exception handler. If Claude rejects the discount token, the handler strips the token and calls a third time, while the guest waits in silence.

The Claude Messages API can do this within one call. The token belongs to fallback credit, a beta feature that lowers the cost of retrying a refused request on another model. A failing token sent as a string returns a 400 error by default. Sent as an object with `best_effort` mode, a failing token yields the answer at the normal price. In the Python SDK:

```python
token = response.stop_details.fallback_credit_token
retry = client.beta.messages.create(
    model="claude-opus-4-8",
    max_tokens=1024,
    cache_control={"type": "ephemeral"},
    messages=messages,
    fallback_credit_token={"token": token, "mode": "best_effort"},
    betas=["fallback-credit-2026-07-01"],
)
```

The first request needs the same beta. To learn whether the discount applied, check `usage.fallback_credit` on the retry for the status `redeemed`.